**How often should the scheduler run?**

*I've got a cron job renewing Linked billing tokens every 15 minutes. Good enough?*

That's too slow. Call `refresh_connection(connection_id)`, the function in Anthropic's Python sample for Linked billing (Claude Platform OAuth, beta), more often than every 10 minutes for each customer. It contacts `auth.claude.com` only when the access token has 600 seconds or less left, so a 15-minute gap can skip that margin entirely. Earlier calls just return the stored token and its expiry:

```python
REFRESH_MARGIN_SECONDS = 600

if not force and tokens.expires_at - time.time() > REFRESH_MARGIN_SECONDS:
    return tokens.access_token, tokens.expires_at
```

To refresh a token that isn't near expiry, pass the keyword-only argument `force=True`. It doesn't override a hold, the stored mark that the refresh token might have been used: a held connection raises `RefreshOnHoldError` regardless.